Taking part in a Model Context Protocol (MCP) Working Group or Interest Group counts as a recognized route to advancement among the project's org-wide contributor roles. Those roles are Member, Maintainer, Core Maintainer and Lead Maintainer, and they are defined by the MCP Contributor Ladder in SEP-2148. The proposal that links group participation to the ladder is its companion, SEP-2149 on group governance and the charter template. That Specification Enhancement Proposal (SEP) dates from 2025-01-15 and holds Final status as a historical record.